**How do I write a literal price like $5 in the command body of a Claude Code skill?**

Put a backslash in front of the dollar sign. Claude Code 2.1.163 (June 4, 2026) added the `\$` escape syntax for skills, and its job is to include a literal `$` before a digit in a command body. For example, this line in a command body produces the text "$5":

```
The monthly fee is \$5.
```

The escape was introduced for the case where a digit follows the dollar sign. It dates from 2.1.163, so confirm your version with `claude --version` before relying on it in a skill.